Saved in an engineer's notes at a solar-panel installer is the long credential string pasted in on the day the job-scheduling MCP server was first connected to Claude. He intends to reuse it while replacing the connection's secret.

It will have expired. For an MCP tunnel on Claude Platform (research preview) deployed with Docker Compose and programmatic access, token rotation re-runs the setup component, which authenticates through Workload Identity Federation. It needs a newly minted OIDC JWT from his identity provider, plus the federation rule ID and organization ID:

```bash
export ANTHROPIC_FEDERATION_RULE_ID=fdrl_...
export ANTHROPIC_ORGANIZATION_ID=00000000-0000-0000-0000-000000000000
export ANTHROPIC_IDENTITY_TOKEN=...
```

He also increments `--token-version` in `docker-compose.yaml` before running `docker compose run --rm setup`. Since authentication goes through federation, no API token exists for him to revoke afterward.